**Who an agent runs as, what it knows how to do, and how it is labelled**

Creating an agent in Claude Managed Agents means sending `POST /v1/agents` with the beta header `anthropic-beta: managed-agents-2026-04-01`. Besides the required `model` and `name`, three optional fields describe the agent's principal, its skills and its labels.

The `execution_identity` field names the execution principal, the identity used for the agent's runs. The default is the Anthropic-managed service account, written `{"type": "service_account"}`. It carries no identifier, so `type` is its only key. The alternative is an AWS IAM role, written with `type: "aws_role"` and a `role_arn`. The ARN may be up to 2048 characters long and must match `^arn:aws(-[a-z]+)*:iam::[0-9]{12}:role/[\w+=,.@/-]+$`, which means the account segment has exactly 12 digits.

The `skills` array lists the skills available to the agent. An Anthropic-managed skill has `type: "anthropic"` and a `skill_id` of 1–64 characters, such as `"xlsx"`. Its `version` pins a particular version, and leaving it out selects the latest. A skill that a user created has `type: "custom"` and its own `skill_id`.

The `metadata` map stores arbitrary string pairs. It holds at most 16 pairs, with keys up to 64 characters and values up to 512 characters.

```json
{
  "model": "claude-opus-5-5",
  "name": "spreadsheet-helper",
  "execution_identity": {
    "type": "aws_role",
    "role_arn": "arn:aws:iam::123456789012:role/my-agent-runner"
  },
  "skills": [{"type": "anthropic", "skill_id": "xlsx"}],
  "metadata": {"team": "finance"}
}
```

Removing the `execution_identity` block from this body, or sending it as null, stores the service account instead.